# Five mistaken assumptions about access and logging on the Claude Code self-hosted runner

The self-hosted runner executes Claude Code cloud sessions on your hosts, within self-hosted environments (public beta on Team and Enterprise plans). Nested model access, enabled with `--nested-model-access` on v2.1.327 or later, lets a session's commands run `claude -p` as the session's owner.

**"`availableModels` restricts nested calls."** The runner checks each call's model against `--nested-model-allow <models>` (`SELF_HOSTED_RUNNER_NESTED_MODEL_ALLOW`), not against the host's `availableModels` setting. This comma-separated list of model IDs is required with nested access. The flag is repeatable, and a trailing `*` makes an ID match as a prefix.

**"The call budget is a spending limit."** `--nested-model-call-budget <n>` (`SELF_HOSTED_RUNNER_NESTED_MODEL_CALL_BUDGET`) allows at most `200` calls per session by default. It counts calls without capping spend, and a runner restart or a move to another runner restarts the count.

**"Denied nested access leaves no trace."** When the runner doesn't open access for a session, it logs `nested model access NOT OPENED` and gives the reason.

**"Setting a log file silences the console."** `--log-file <path>` (`SELF_HOSTED_RUNNER_LOG_FILE`) mirrors logs to a file with `0600` permissions in addition to stdout and stderr. It is unset by default, and `self-hosted-runner doctor` requires it to tail logs locally.

**"`--no-agent-proxy-session-tokens` means sessions hold no tokens."** The flag, off by default and also set with `SELF_HOSTED_RUNNER_NO_AGENT_PROXY_SESSION_TOKENS=1`, makes the runner register directly. Both the runner and its sessions then hold tokens that also work without the self-hosted Agent Proxy, the service configured through `--agent-proxy-url`.